A finance analyst reviewing an AI budget assumes that the model with the higher price per run is the more expensive choice. A test in Anthropic's case study on Doppel, a phishing-defense company, shows why that can be wrong. In a deep-pivoting test from October 5 to 14, 2026, Doppel ran Claude Opus and Claude Sonnet on the same stream of alerts. Pivoting means following something unique to an attacker to find related sites and infrastructure. Each Opus run cost about twice as much, but it found about three times as many distinct domains, so each domain found cost about 30% less. According to the case study, this is why Doppel looks at cost per task completed, not cost per token.